Handing a refused Claude Fable 5.2 request to Claude Opus 4.8 on the server, in Python, starts with the beta namespace of the Claude API client. The request names the primary model, sends the beta flag, and lists the backup in `fallbacks`:

```python
import anthropic

client = anthropic.Anthropic()
reply = client.beta.messages.create(
    model="claude-fable-5-2",
    max_tokens=16000,
    betas=["server-side-fallback-2026-07-01"],
    fallbacks=[{"model": "claude-opus-4-8"}],
    messages=[{"role": "user", "content": "Review this deployment script"}],
)
```

Batch requests reject `fallbacks`. Microsoft Foundry, Amazon Bedrock and Vertex AI don't offer it, nor is it listed for Claude Platform on AWS, so use `BetaRefusalFallbackMiddleware` on the client there.